Diego glances at the bar below his Claude Code prompt dozens of times a day, but it is all one shade of text, so he has to read it to learn whether his context usage is still low. He had been typing words like "OK" in capitals to make it stand out.

The Claude Code status line, which displays whatever a configured script prints to stdout, can show color. The script includes ANSI escape codes, the character sequences terminals interpret as formatting, in its output. For example, `\033[32m` produces green, so Diego can print it before the percentage he takes from `context_window.used_percentage` whenever the number is low.

The condition is that the terminal running Claude Code must support ANSI escape codes. He should confirm that for his own terminal before relying on color to carry meaning.